Priya leads engineering at a small tour company, and one of her developers wants to add a travel data plugin to Claude. Before agreeing, she wants to know who made it and whether anyone has confirmed that the maker is who it claims to be.

The plugin is Amadeus Travel Builder, and its listing on the Claude marketplace answers both questions. The listing says it is made by Amadeus and files it under two categories, Travel and APIs. Its developer tier is Verified. On the marketplace, verified plugins come from developers whose identity Anthropic has verified, so the label is a statement about the developer's identity.

Priya can check these details at https://claude.com/marketplace/plugins/amadeus-travel-builder. The same page has the "Add to Claude" link that her developer would use.